**How closeness of meaning is measured**

When two pieces of text mean similar things, their embeddings (vectors that capture meaning) end up near each other in vector space. "Tool search with embeddings", a Python recipe in the Claude Cookbook, relies on this property to find tools for Claude: a request and a fitting tool definition land close together once both are embedded. Ranking tools requires putting a number on that nearness, and the recipe's metric for it is cosine similarity.